An organization that wants its own AI security server to approve or reject claude.ai uploads ahead of storage, and ahead of Claude seeing them, needs a decision point at upload time. Inference hooks provides one: details of the member's file go to that server, which answers with an allow or a deny. The feature is called a file check, and Claude Enterprise organizations have it in beta.